Before committing a sprint to a crop-scouting assistant, an agritech team whose infrastructure runs on AWS wants to know two things: can they run hosted agents there, and can they look into each run and measure what it used?

Claude Managed Agents covers both needs, and session inspection and usage tracking are part of it. Its status is beta on each platform that offers it, namely the Claude API and Claude Platform on AWS. The beta header is:

```
managed-agents-2026-04-01
```

Supported models include `claude-opus-5-5`, `claude-sonnet-5-5`, and `claude-haiku-5-5`, among others. Once sessions are running, team members who are Developers or Admins can inspect them in the Claude Console's session viewer, and each session's `usage` field reports the tokens and list cost it consumed.